Field technicians using Mateo Fernández's mobile app often lose signal halfway through a long tool call to a Model Context Protocol (MCP) server. Having worked with Server-Sent Events (SSE) before, Mateo plans to remember the last event the phone received and, after reconnecting, ask the server to continue from that point with the `Last-Event-ID` header.

That plan does not work with the Streamable HTTP transport in MCP revision 2026-07-28. Resumable SSE streams via `Last-Event-ID` are not supported. In this revision, an SSE response stream is scoped to the request that produced it, and closing that stream is itself the cancellation signal.

Mateo removes the `Last-Event-ID` logic from his design and stops assuming that an interrupted stream can be picked up where it broke off.